**Q: I keep seeing "Claude Motion" mentioned. What is it actually for?**

Claude Motion is a feature that takes content you already have and turns it into a short animation. It is in beta for Team and Enterprise plans. Typical uses include an explainer to play at an all-hands meeting, an animated chart to go in a board deck, or a product walkthrough that helps onboard new customers. If you have a report, a chart, or a set of setup steps and want a brief moving version of it for an audience, Claude Motion is the feature built for that job.